**We run on both the Claude API and Claude Platform on AWS. Is picking the ZDR workspace done the same way on each?**

No, the mechanism differs. Suppose you've separated end customers who are eligible for zero data retention (ZDR) from those who aren't, with one workspace per group.

On the Claude API, credentials do the work: give each workload a credential for every workspace it uses. A service account's federated token is one example. A workload that sends to both workspaces therefore holds two credentials.

On Claude Platform on AWS, you don't select the workspace through a per-workspace credential. Each request names its workspace instead. Claude Models on Google Cloud (Anthropic managed) behaves like Claude Platform on AWS here, with the workspace named on each request.